Picture a shopper chatting with a Claude-based support agent about an order while the reply streams onto the screen in real time. The text travels from the company's server to the shopper's client as a stream, which gives the exchange the smooth, interactive quality that helps when an application works with large language models (LLMs). A chatbot's HTTP service can offer this server-to-client streaming through Server-Sent Events (SSE).